To start or stop a timer, manage a timesheet submission, or log, correct or remove a time entry while chatting with Claude, a person whose agency runs on Productive can use a connector from the Claude marketplace. Time tracking is one of the capability areas that the Productive connector's listing names.